Errors and disapprovals on Google Merchant Center products can be listed by issue, each with its fix, in the Windsor.ai for E-commerce plugin for Claude; the command for this is `/merchant-center-issues`. A separate need is knowing which products are running low and how many days of stock remain at the current sales rate, and the plugin answers it with the `/low-stock` command.